A record of each focused card session holds eight fields: `date`, `subject`, `type` (set to `flashcards`), `n_cards`, `right`, `partial`, `wrong` and `stuck_topics`. Normally it is appended under `session_history` in `study-plan.yaml`. A student with no `study-plan.yaml` still gets a log, because the fallback location is `~/.claude/plugins/config/claude-for-legal/law-student/session-history.yaml`. This bookkeeping happens at the close of a `--session <n>` run in the flashcards skill of the law-student plugin, published in anthropics/claude-for-legal.